**Questions from a sales trainer: using Claude's battlecards for onboarding**

**Where does the training material come from?**
It starts with lost deals. A prompt can ask Claude to pull closed-lost CRM deals from a chosen period, such as the last 6 months, in which named competitors appear in the competitor field. Claude reads the notes for patterns per competitor, and the same prompt can send it to the web for competitor websites, G2 reviews and recent positioning. The results feed battlecards, which are guides for selling against each rival.

**What keeps the cards realistic?**
Context from you does. For battlecards to mirror real selling situations, Claude has to know about your product, the competitor and the sales scenarios your team typically faces.

**What will a new hire find on a card?**
The format is built for quick lookup during a sales call. Tabs can cover vulnerabilities, talk tracks, discovery questions, objections and positioning. The objections tab pairs each common objection with what to say and which proof points to reference. A sidebar can add win metrics and red flags that indicate when to walk away from a deal.

**Can Claude turn this into practice sessions?**
Yes. Once the battlecards exist, Claude can use the same competitive intelligence to write realistic role-play sales calls for new team members, drawn from actual objections in your loss data. A trainer might request three scenarios from losses to one competitor, each with the objection, the team's response and the follow-up questions likely to come next.